# Proposal to the engineering lead: use the claude-api skill for our Sonnet upgrade

Hi Dana,

I suggest we move the invoice extraction service to Claude Sonnet 5.6 with `/claude-api migrate`, a subcommand of Anthropic's open-source `claude-api` Agent Skill.

**Setup effort.** Claude Code ships with the skill, so most of us install nothing. The alternatives are a Claude Code plugin from the `anthropics/skills` plugin marketplace, or this command against the Anthropic skills repository:

```bash
npx skills add https://github.com/anthropics/skills --skill claude-api
```

**Containing the change.** We control the reach by describing it in the prompt. Wording such as "this project", "everything under src/" or "apps/api.py and apps/worker.py" selects the whole project, one directory or particular files.

**Edits I expect.** Our extractor prefills the assistant message, and the skill converts that pattern to structured outputs where applicable. Because Claude Sonnet 5.6 is on the list for fallback setup, it also adds code to retry refused requests, through server-side fallback (typically `fallbacks: "default"`), the SDK middleware or a fallback credit. That list also holds Claude Sonnet 5.5, Claude Opus 5.6, 5.5 and 5, and Claude Fable 5.2, 5.1 and 5.

**What remains ours.** Each change comes with a reason as the skill edits. Prompts that deal with length, tool triggering, subagents or instruction following get flagged if they might act differently on the target model. The final output is a verification checklist for us, usually integration tests, length-controlling prompts, and fresh cost and rate limit baselines. I would reserve time for that list.

Marek